Setting `max_tokens` on the Claude API advisor tool definition (beta) does more than bound the output. The server also places a remaining-tokens budget block in the prompt of the advisor, the higher-intelligence model that the executor model consults for planning. The block is there so that the advisor shapes its output toward the cap, which covers thinking plus text on each call.

```json
{"type": "advisor_20260301", "name": "advisor", "model": "claude-opus-5-5", "max_tokens": 4096}
```